For a handful of common operations, a developer on the Claude API does not have to design a schema, because Anthropic publishes one. Shell commands use `bash`, file edits use `text_editor`, scratchpad memory uses `memory`, desktop control uses `computer`, and browser control uses `browser`. The application still does the work: it receives a `tool_use` block, performs the operation and replies with a `tool_result`, just as for a tool of its own design. These five are called Anthropic-schema tools.